To predict what an hour of agent work will cost, price the tokens first and the time second. On Claude Opus 5.6, 50,000 input tokens × $4 / 1,000,000 is $0.20, and 15,000 output tokens × $20 / 1,000,000 is $0.30. One hour in `running` status at $0.08 USD completes the sum of $0.58 USD. This input, output and runtime calculation is how a Claude Managed Agents session is estimated for any model, with that model's own rates substituted.